**Halfway through a session I'd like to swap in a stricter `confirm` callback on my existing toolset object. Is reassigning it fine?**

That isn't supported. Options on the browser and computer toolset classes, in beta in Claude's Python and TypeScript SDKs, are fixed once the instance has been constructed. The rule covers `confirm` (the callable that approves or refuses calls) along with the rest: `configs` (enabled members), `tool_configs` / `toolConfigs` (fields for the `tools` entry) and, on the browser class, options such as `url_policy` / `urlPolicy` and `file_policy` / `filePolicy`.

Settle the values before you create the toolset and pass them to the constructor, as in `MyDesktop(display, confirm=confirm)` in Python, where `MyDesktop` is your own driver class.